A logistics software company got one freight client set up to keep retained Claude conversations in dedicated storage on Amazon Bedrock. A second client has signed, and a developer assumes the earlier setup already covers it.

It doesn't. A platform offering Enterprise Frontier Safeguards (EFS), which keeps retained prompts and responses in customer-controlled storage, repeats onboarding for every end customer who uses EFS. The work starts once that customer's S3 bucket and KMS key have been chosen or set up. Onboarding opens with these steps:

1. Check that the customer is eligible.
2. Create a user profile, which identifies the customer to Anthropic.
3. Wait for Anthropic to approve the profile.
4. Create a Bedrock project for that customer alone.
5. Link the project to the profile.

Saving the bucket and key on the project and turning on EFS for it come afterward. This separation lets Anthropic isolate one customer's issue from the others.